"Our booking gateway still needs its stored secret on each request, but I also want to know which agent sent it," says a developer at a wedding venue marketplace. Her agents run on a self-hosted Claude Managed Agents server.

That server can sign an agent identity token, a short-lived JWT naming the agent. An `auth` field on the MCP server entry sends that token instead of the vault credential, which would drop her stored secret. To deliver both, she swaps `auth` for `agent_token_header`:

```yaml
mcp_servers:
  - type: url
    name: tickets
    url: https://mcp-gateway.example.com/tickets
    agent_token_header:
      audience: https://mcp-gateway.example.com
```

The gateway now reads two headers. `Authorization` carries the vault credential, exactly as it would for an entry that has neither field. `Agent-Identity-Token` carries the token by itself, without a `Bearer` prefix, so her parsing code should not expect one.